New contracts pile up in a shared intake folder overnight, and legal operations manager Grace spends each morning opening them one by one to start reviews. She wants the first pass waiting when the lawyers sit down.

A scheduled task in Claude Cowork handles this. Grace can open **Scheduled** in the sidebar, or ask Claude to set it up:

```
Set up a scheduled task for weekdays at 9am: check Contracts/Intake for new files and run /review on each one, writing the clause table and redlined draft to a subfolder named for the counterparty.
```

Here `/review` is the Commercial Legal plugin's skill, customized by her team, that checks an agreement against the playbook. Each weekday at 9am the task looks in Contracts/Intake, reviews every new file, and writes the results to a counterparty subfolder.